**Decision guide: is the mgdb plugin right for your account and project?**

mgdb (metagenomic database) is a plugin for exploring proteins and genomes from public archives with Claude. Four questions determine whether it fits.

**Is the account one that mgdb turns away?** Sign-ins are not accepted from K-12 schools, Claude for Teachers accounts or Claude Console accounts. The same holds for organizations with special data-handling terms. The named cases are zero data retention, the HIPAA-ready configuration, IP allowlisting, Access Transparency and customer-managed encryption keys, and other special data-handling terms are excluded too. Admins of these organizations shouldn't add mgdb.

**Is the account on an eligible plan?** If none of those exclusions apply, a Claude account on any of six plans can sign in: Free, Pro, Max, Ultra, Team or Enterprise. The plugin is still in beta, and its use is subject to hourly limits.

**Does the project depend on recent genomes?** mgdb holds a fixed snapshot with a cutoff in early February 2026. Genomes released later than that are left out, so a project about them will not find them in mgdb.

**What license or credit comes with the data?** Three contributors' data, from GTDB, SPIRE and Biohub's ESM Atlas, is under CC BY-SA 4.0. Some further data comes from the DOE Joint Genome Institute. Where the origin of a result is known, the result displays its license or credit.